Money was tight for a part-time bookkeeper in Buenos Aires who used Claude's Free plan. She hesitated to invite friends for a chance at four months of the Max plan, worried that a win would leave her stuck on an expensive subscription once the prize ran out. The Claude 4 Invite Contest did not work that way. When the four prize months expired, a winner was put back into the original subscription or plan held before winning. For her, that meant returning to the Free plan, and a winner who started on Pro would return to Pro. As a Free user aged 18 or older in Argentina, she was eligible, and each unique new user who joined through her referral link and sent a message earned her an entry.